**I can't find `TruncatedToolInput` among the `@anthropic-ai/sdk` exports. What is it doing in this Claude retry handler?**

It is a class that your application defines. Around a streaming beta tool runner (`client.beta.messages.toolRunner` with `stream: true`) in TypeScript, you throw it yourself when a turn's `stop_reason` shows cut-off tool input or `schema_enforcement_failed`, and the `catch` block recognizes it as something to rethrow:

```typescript
class TruncatedToolInput extends Error {}

// in the catch block; attempt counts consecutive failures
if (err instanceof Anthropic.APIError || err instanceof TruncatedToolInput || attempt >= 2) {
  throw err;
}
runner = client.beta.messages.toolRunner({ ...runner.params });
```

API errors, your own `TruncatedToolInput`, and anything past the retry cap go up to the caller. Two failures remain for the retry: tool-input JSON that the SDK cannot parse, and a connection dropped mid-stream. Neither one is an `Anthropic.APIError`, so both fall through to the line that builds a new runner.